A Slack member can show spend in a per-user report without having asked Claude for anything. Starting a thread is enough when Claude did work there unprompted, acted on no particular member's message, and nobody mentioned it into the thread. Had someone mentioned Claude in, that person would carry the spend, and a member whose message Claude acted on outranks both. Claude Tag applies this order to work Claude picks up on its own, reported by `claude_tag_user_id` in the beta cost endpoint of the Claude Enterprise Analytics API.